Before each release of a mobile carrier's plan-shopping assistant, a developer pastes the same dozen questions from a spreadsheet into the chat and reads the answers. The check is slow, gets skipped on busy days, and is not part of the build pipeline.

The assistant is built on Claude for commerce, Anthropic's open-source blueprint for shopping and merchant agents, and the blueprint's Claude Code plugin can replace the spreadsheet with an eval suite, which is a repeatable set of test cases for the agent. The command is:

```
/author-commerce-evals
```

It builds three pieces: a runner, the first cases written against your own catalog, and a replay gate for CI (continuous integration). For the carrier, the first cases use its real plans instead of the fictional data in the blueprint's examples, and the replay gate puts the check in CI.